To keep fast lookups from queuing behind slow ones, a freight broker's engineering team planned two separate conversations with Claude: one for checking a truck's location, another for a route optimization that takes minutes.

One conversation can carry both. With parallel tool use, Claude calls several tools in one response, and some of those tools can be async: run in the background and reported later. The application answers the location call immediately with a `tool_result`. It answers the optimization call with a running result, starts the work, and sends the final output afterward as a late result. A wait tool joins the tool list so that Claude can wait for the work:

```python
{"type": "wait_20261101", "name": "wait", "max_wait_seconds": 600}
```

The 600-second limit is the application's choice. Only certain models support async tools, and the SDK's tool runner doesn't, so the team's Python loop calls the Messages API directly.